**Q: We run on Amazon Bedrock and trace our calls with OpenTelemetry. Did the mid-December 2026 releases of the Anthropic C# SDK add anything in either area?**

Each area got one addition, in separate releases. For Amazon Bedrock, version 13.22.0 of the Anthropic C# SDK (2026-12-16) added two caller types to the API support: IAM user and root user. For tracing, version 13.21.0 (2026-12-14) added the refusal category to the OpenTelemetry spans that the client produces.

The two changes were listed independently: the caller types as an API feature and the span change as a client feature. Upgrading to 13.22.0 or later gets you past both releases, while 13.21.0 has only the OpenTelemetry change.